**Questions and Answers: Prerequisites in Anthropic's Math Differentiation Reference**

*Where does the guidance live?*
It is in `references/math.md`, part of the `k12-lesson-differentiation` skill in Anthropic's k12-teacher-skills repository on GitHub. The skill loads that file when the lesson's subject is math.

*Can Claude pick which differentiation rules to follow?*
No. The file contains eight rules and instructs Claude to apply all of them to every differentiated lesson.

*Why does the file call prerequisites non-negotiable in math?*
Its argument is that math learning compounds. Scaffolding alone cannot help a student make sense of a current concept if the prior-grade concept is missing, and that gap is typically the actual obstacle.

*Is the same true in other subjects?*
The file draws a contrast with English language arts (ELA) and science, where it says "same objective, different access" is often sufficient. Designing around prerequisite identification, which it considers appropriate for other subjects, "would be a pedagogical compromise in math."

*How is the prerequisite identified?*
Claude runs a fallback chain of three steps. The first is a lookup in the Learning Commons Knowledge Graph. The second is a partial match, which offers the closest Common Core (CCSS) prerequisite as a proxy. The third is a concept-level description written in plain language.

*Are all three steps always run?*
No. The chain stops at the first step that yields a result, so the plain-language fallback is reached only if no CCSS analog exists.